**Where Claude Cowork users are told to install community plugins**

Claude Cowork users are sent to a web address, claude.com/plugins, to install plugins, while Claude Code users get command-line instructions. The Cowork direction appears under the heading "Using this marketplace" in the README of anthropics/claude-plugins-community. That GitHub repository is deprecated, and its opening warning names claude.ai/plugins as where plugins should be found instead.